Network traces from a museum ticketing helper show a property in Claude API replies that has no counterpart on the Go struct the code receives. The developer considers declaring a private copy of the struct with one more field just to read it.

The Anthropic Go SDK holds on to such properties already. When a response struct, for example the result of `client.Messages.New()`, doesn't define a property, that property is found in `message.JSON.ExtraFields`. Its type is `map[string]respjson.Field`, so the key is the property's name and the value is a `respjson.Field`. Calling `Raw()` on the value gives the property's raw JSON as a string:

```go
raw := message.JSON.ExtraFields["my_field"].Raw()
fmt.Println(raw)
```

The placeholder `my_field` is swapped for the name seen in the trace. Properties that the struct does define are read differently, as in `message.JSON.ID.Raw()`.